Workload Identity Federation is the method to use for authenticating Claude API calls in CI (continuous integration). The `ant` CLI's `ant auth login` credentials can authenticate requests made with `curl` or another HTTP client, but CI is the case where a different method applies. A CI job that calls the Claude API should be set up with Workload Identity Federation rather than with those login credentials.